# Worked example: giving Claude a tool that pages through past sessions

This example, written with the Python Agent SDK, exposes session history for one project as a custom tool.

The data comes from `list_sessions()`, which returns past sessions with their metadata as `list[SDKSessionInfo]`. The function is synchronous and returns immediately, so the handler calls it without `await`.

```python
from typing import Any
from claude_agent_sdk import (
    tool, ToolAnnotations, create_sdk_mcp_server,
    list_sessions, ClaudeAgentOptions,
)


@tool(
    "recent_sessions",
    "List past sessions, ten per page",
    {"page": int},
    annotations=ToolAnnotations(title="Recent sessions", readOnlyHint=True),
)
async def recent_sessions(args: dict[str, Any]) -> dict[str, Any]:
    sessions = list_sessions(
        directory="/path/to/project",
        limit=10,
        offset=args["page"] * 10,
    )
    text = "\n".join(f"{s.summary} ({s.session_id})" for s in sessions)
    return {"content": [{"type": "text", "text": text}]}


server = create_sdk_mcp_server(name="session-history", tools=[recent_sessions])

options = ClaudeAgentOptions(
    mcp_servers={"history": server},
    allowed_tools=["mcp__history__recent_sessions"],
)
```

`directory` restricts the list to one project, and dropping it would return sessions from every project. `limit` caps how many sessions come back, and `offset` skips that many from the start of the sorted results, so page 0 skips none and page 1 skips ten. If `/path/to/project` sits inside a git repository, sessions from all of its worktree paths are included, because `include_worktrees` defaults to `True`.

The decorator returned by `tool()` wraps the async handler and makes `recent_sessions` an `SdkMcpTool`. The handler gets its input as an `args` dict and answers with a `content` list. Since listing sessions modifies nothing, `readOnlyHint` is raised from its default of `False` to `True`, and `title` gives people a readable label.

`create_sdk_mcp_server()` hosts the tool in-process within the application. With `version` omitted, the server reports `"1.0.0"`, and the returned `McpSdkServerConfig` goes into `mcp_servers`.